Customers of Anthropic's Enterprise Frontier Safeguards need a way to learn about risks that automated safety monitoring, the layer that looks for misuse across many requests, has found. Each time the monitoring finds one, it creates a record for the customer's review. The record leaves out inputs and outputs. It is available through an API or from the customer's cloud storage, and it can be integrated with security information and event management systems. Anthropic calls this record a Safety Case.